The learning team at a retail bank's head office emails a form around each quarter to ask who has signed up for Claude training. Replies arrive late, and names don't always match the staff directory. A developer on the team is asked to fill the internal training tracker automatically.

The Admin API can read Claude Academy enrollments directly. The developer needs an Enterprise Admin API key that holds the `read:academy` scope, a scope being a named permission that determines what a key may do. With it, the key reads Claude Academy enrollments, including members' email addresses.

Those addresses give the tracker something to match against the directory in place of hand-typed names. Because `read:academy` isn't a Compliance API scope, an organization owner cannot select it, and the developer's request goes to the primary owner, who can select any scope.